Whether a GitHub Actions step uses `uses: anthropics/claude-code-action` or a local action with a `claude_args` input, the anthropics/claude-agent-sdk-typescript repository treats it as a step that runs the Claude Code action and puts it in auto permission mode. According to the repository's CLAUDE.md, every such step does this by including the following flag in `claude_args`:

```
--permission-mode auto
```